**Should I build a backfill job for when an eligibility list version is superseded?**

*Hundreds of our Claude API user profiles carry a mark pointing at an older `elst_` ID. I figured those go stale and need rewriting with the current one.*

Skip the backfill. The mark, which is the `efs_edc_20261119` entry in a profile's `policy_attestations` saying that an end customer is eligible for zero data retention (ZDR), isn't affected when Anthropic publishes a new list version or retires an old one. Marks you've already made stay as they are, and there's no need to send them a second time. Version changes matter for marks you still have to make: use the new file for end customers not yet marked, since a retired version's ID gets a `400` error.